# Design note: how subagents in Claude Code `-p` runs get through failures

A `-p` run is Claude Code's non-interactive mode. This note describes three failures that can reach a subagent in such a run without stopping it at once.

**A response is cut off.** When a subagent's streamed response breaks with text but no tool calls in it, Claude Code prompts the subagent to continue. `The response above may be incomplete` becomes its last message only when those continuations run out. The same holds in interactive sessions. Before v2.1.257, the notice came at the first cut-off.

**A safety check refuses the classifier request.** Auto mode sends the conversation to a classifier model, and a separate API safety check can block that request because of earlier content. With `permissions.denyInsteadOfPrompting` off, an action requested by a background subagent can fail, and the subagent keeps going. The error result contains:

```text
Agent aborted: auto mode classifier request refused by the safety safeguard in headless mode
```

The main conversation of the `-p` run receives a denial instead, as interactive sessions do. Such denials are left out of the count toward auto mode's pause thresholds. Before v2.1.225, they were counted and carried the same rejection message as a genuine classifier block.

**The conversation outgrows the classifier request.** If Claude Code can't compact it on its own, and the run has no permission host to answer prompts, the action runs only when a PermissionRequest hook allows it. A background subagent's action can fail instead, with an error result containing:

```text
Agent aborted: auto mode classifier transcript exceeded context window in headless mode
```

Despite the word `aborted`, the subagent and the run both keep going.